**KB5129195, KB5129242, and KB5129236: the Cowork file access fix**

These three Microsoft updates fixed the issue where Cowork in Claude Desktop could not reach your files on Windows PCs, as reported on 2026-09-14. KB5129195 was the fix for Windows 11 24H2 and 25H2, KB5129242 for Windows 11 23H2, and KB5129236 for Windows 10 21H2 and 22H2. The instruction was to install the latest Windows update and restart the PC. No Claude Desktop update was needed.